MindMeister is a plugin listed in the Claude marketplace on claude.com. Its listing sums up its function in one line: "Build, search, and edit mind maps in Claude." A mind map is a visual, structured layout of ideas, and with the MindMeister plugin added to Claude, a person can create such maps, look through them and change them from within Claude.